**Comparison: Which Claude model does which job at Deepgram**

Deepgram, a speech-model startup, uses Claude both inside the company and in its product. Anthropic's case study names these assignments by model family, without version numbers.

| Setting | Model | Job |
|---|---|---|
| Internal work | Claude Opus | Heavy coding and reasoning |
| Internal work | Claude Haiku | High-volume automation |
| Voice Agent API, Advanced tier | Claude Sonnet | Reasoning step |
| Voice Agent API, Standard tier | Claude Haiku | Reasoning step |
| Deephive, central agent | Opus-class | Reads the problem and spawns workers |
| Deephive, workers | Sonnet-class | Pull context in parallel, read-only |

The case study describes the Opus model that Deepgram uses internally as better at tool use. In the Voice Agent API, Claude is paired with Deepgram's own Nova, Flux and Aura voice models, and end-to-end latency is under about 700ms.

Deephive is Deepgram's in-house multi-agent support system, built with Claude Code by an engineer named Jake. Its workers gather context from Slack, DevRev, Notion, GitHub and Asana, then synthesize a diagnosis and draft internal handoffs and customer replies. A human must approve anything that is sent or changed. For top accounts, including Anthropic, this approach reaches GPU-spec recommendations in minutes and goes from root cause to pull request in hours.

Model quality was one of Deepgram's selection criteria. Its DG2 rebuild began with a bake-off of Claude Code against other coding agents, which weighed raw quality on Rust, Python and infrastructure-as-code codebases alongside fit with internal tools, self-verification and zero-friction access for every engineer. After Claude Opus 4.6 arrived, one Deepgram power user said, "The model is just better, full stop."